**Q: We run a lot of MCP servers. What does Gusto put around Claude Code's auto mode, or is the classifier its only control?**

The classifier is one layer of a broader defense-in-depth setup at Gusto, according to Anthropic's August 7, 2026 article. Gusto routes its MCP traffic through a governed proxy layer that has tool guards and prompt inspection. As a result, agents work with tightly scoped permissions before auto mode ever weighs in. Auto mode is the Claude Code setting whose classifier evaluates each action and blocks those that look potentially harmful, and at Gusto it makes those decisions for agents whose permissions have already been narrowed.